**When users are waiting on Claude's answers**

If people wait while a Claude model responds, accuracy scores and cost per completed task leave a question open. An eval built on those two measures shows how often each model is right and what a finished task costs, but it says nothing about how long the answers take. Fill the gap by timing every model's responses on the cases you already scored, which gives you the missing measure, latency.